Whether Claude may show maps, images and other visual content from third-party services is an organization setting, and so is whether artifacts may use connectors. Changes to either one are listed by the Claude Compliance API at `GET /v1/compliance/activities`, as items under `updates` in a `ClaudeOrganizationSettingsUpdated` activity. The item about third-party visual content has the type `third_party_interactive_content_enabled`, and the item about connectors in artifacts has the type `artifact_connectors_enabled`.